The IT lead at a property management company made an email-reply skill available to 300 leasing agents. Her report shows a dozen Outlook sessions, and she suspects the counter is broken.

The count measures activation, not availability. In the Claude API's Get Skill Usage endpoint (`GET /v1/organizations/analytics/skills`, Claude Enterprise plan, API key with the `read:analytics` scope), the Office Agent session counts under `office_metrics` include a skill only when it is explicitly activated. That means the model invokes it, or the user does so via the skill's slash command, and its instructions are read into context as part of that activation.

Skills that are merely installed or listed as available add nothing. Neither does content that reaches the context preloaded, hook-injected or read as a plain file. Her `office_metrics.outlook.distinct_session_skill_used_count` of 12 therefore means twelve distinct sessions in which the skill was actually invoked.